Workspaces on Claude Platform can be managed via API as part of organization management. The supported operations include creating a workspace, listing workspaces and archiving a workspace. Member management for workspaces is available via API as well, so both the workspaces and their membership can be handled programmatically.